On a new laptop, a bootcamp graduate named Kwame wants to try the Claude Cookbook scheduled repository reviewer, a Python recipe for the Claude Agent SDK. He has an Anthropic API key and Python 3.11, and he would like to avoid pasting the key into notebook cells.

Setup takes three steps. He installs the dependencies first:

```
pip install -U "claude-agent-sdk>=0.2.140" python-dotenv
```

Next he creates a `.env` file that holds the key:

```
ANTHROPIC_API_KEY=your_key_here
```

Finally he loads it into the environment from Python:

```python
from dotenv import load_dotenv
_ = load_dotenv()
```

Inside the notebook, the install line is written as `%pip install` with the same arguments. Kwame also runs the notebook from its own directory, so that the files it writes land beside it.